**Correlating outcome events by their identifiers**

Anyone storing the events of a Claude Managed Agents outcome needs to know which fields tie them together. An outcome, in beta under the `managed-agents-2026-04-01` header, is a goal that the agent iterates toward while a grader scores the work against a rubric.

**`outcome_id`** first appears when the platform echoes back the `user.define_outcome` event, along with a `processed_at` timestamp. The event you send has no such ID:

```json
{
  "type": "user.define_outcome",
  "description": "Build a DCF model for Costco in .xlsx",
  "rubric": { "type": "file", "file_id": "file_01..." },
  "max_iterations": 5
}
```

The ID matters most in long sessions. Only one outcome can be active at a time, yet several can follow one another, each defined after the terminal `span.outcome_evaluation_end` event of its predecessor. Grouping evaluation events by `outcome_id` shows which outcome each one belongs to.

**`iteration`** distinguishes the grading passes within an outcome. A `span.outcome_evaluation_start` event, emitted as the grader begins on one loop, holds `id`, `outcome_id`, `iteration` and `processed_at`. Counting starts at zero: the first evaluation is `0`, the one following the first revision is `1`, and the sequence continues from there.

**`outcome_evaluation_start_id`** on the end event points back to the `id` of the start event, but a join on it must tolerate a blank. Sending `user.interrupt` pauses the current outcome and yields an end event whose `result` is `interrupted`, whether or not evaluation had begun. When no `outcome_evaluation_start` preceded the interrupt, the field is an empty string. After the interruption a new outcome may be started.